**Q: No scripting for me, please. Can the whole customer-linked EFS workspace be made by hand in the Claude Console?**

It can. On Claude Platform, an Organization Admin opens the Workspaces page and follows **Create workspace**. For Enterprise Frontier Safeguards (EFS) with a bucket that the customer holds, select four things:

- **Use this workspace exclusively for one of your customers**
- **Enterprise Frontier Safeguards**
- the customer's bucket, for both storage settings
- the customer's key, if there is one

Check the choices before confirming. The workspace's customer can't be changed or removed afterward, and attaching a key is permanent. Access Transparency also turns on permanently for the workspace. During the beta, talk to your Anthropic account team before attaching a customer's bucket or registering their key.